An `AnthropicError` thrown when TypeScript code reads `userProfiles` or `beta.userProfiles` on an `AnthropicBedrock` client is intended behavior, because that client doesn't serve user profiles. The other client in the package, `AnthropicBedrockMantle`, started putting `user_profile_id` into the body of its Messages and token counting requests in the same release. Both behaviors arrived on 2026-10-20 with version 0.36.0 of Anthropic's `@anthropic-ai/bedrock-sdk`.